`@anthropic-ai/foundry-sdk` is Anthropic's dedicated npm package for calling Claude in Microsoft Foundry from TypeScript. Installing it is the SDK setup step for that language. When the application authenticates with Microsoft Entra ID, a second package is needed: `@azure/identity`, the Azure Identity library. Both commands are shown below, and the second applies to the Entra ID case.

```bash
npm install @anthropic-ai/foundry-sdk

# For Entra ID authentication, also install the Azure Identity library
npm install @azure/identity
```